Tools, context management and structured outputs are three examples of the capabilities Claude offers on Claude Platform, and there are more. A developer whose first Claude API call works, and who wants to know what else is available before designing an integration, can survey the whole range in one place. That catalog of Claude capabilities is called the Features overview.